`ISetVideoOrderHelper` is the Zoom Meeting SDK helper that batch-sets the video order in gallery view. It is useful for arranging participant videos in a specific layout. The helper is Windows-only, so the example in the Zoom plugin's Windows Meeting SDK guide places `GetSetVideoOrderHelper()`, and the code that uses the helper, inside `#if defined(WIN32)` guards. The example also checks the returned pointer for null.

```cpp
#if defined(WIN32)
IMeetingVideoController* videoCtrl = meetingService->GetMeetingVideoController();
if (!videoCtrl) return;

ISetVideoOrderHelper* orderHelper = videoCtrl->GetSetVideoOrderHelper();
if (!orderHelper) return;
#endif
```